Search demand, difficulty and relevance to the user's business combine into a single opportunity score of high, medium or low for each keyword. That score sets the order of 15 to 25 keywords in a table headed Keyword, Est. Difficulty, Opportunity Score, Current Ranking, Intent and Recommended Content Type. Claude produces this table when running the `/seo-audit` skill from the marketing plugin in Anthropic's anthropics/knowledge-work-plugins GitHub repository.